To produce a few sample sessions while spending as few tokens as possible, a Claude Agent SDK run can be limited to one turn with no tool loop. The session browser tutorial in the Claude Cookbook (March 30, 2026) does this in Python with `max_turns=1` and `allowed_tools=[]` on `ClaudeAgentOptions`:

```python
from claude_agent_sdk import ClaudeAgentOptions

opts = ClaudeAgentOptions(
    model="claude-haiku-5-5",
    cwd=DEMO_DIR,  # dedicated project directory
    max_turns=1,
    allowed_tools=[],  # text-only, no tool loop
    setting_sources=[],
    permission_mode="default",
)
```